**Troubleshooting: no MCP elements appear in Claude for Desktop**

*Symptom:* you built a Model Context Protocol (MCP) server, such as the Ruby weather server, but Claude for Desktop shows no MCP interface elements.

*Background:* Claude for Desktop displays its MCP UI elements only when at least one server is properly configured. The checks below cover what a proper setup involves.

**Is the app current?** Testing a server calls for Claude for Desktop to be installed and on the latest version. The download is at https://claude.ai/download, and an existing installation should be updated.

**Did you edit the right file?** The configuration file is `claude_desktop_config.json`, and its location depends on the operating system:

| System | Path |
|---|---|
| macOS | `~/Library/Application Support/Claude/claude_desktop_config.json` |
| Linux | `~/.config/Claude/claude_desktop_config.json` |
| Windows | `$env:AppData\Claude\claude_desktop_config.json` |

If nothing exists at that path, create the file yourself.

**Is the server under the right key?** Server entries belong inside `mcpServers`.

**Is `cwd` absolute?** The `cwd` field of the entry names the project directory and has to be an absolute path. Run `pwd` on macOS or Linux, or `cd` in Windows Command Prompt, from inside the project directory to print it. On Windows, the path in the JSON needs double backslashes (`\\`) or forward slashes (`/`).

**Did you save and restart?** After the entry is added, the file has to be saved and Claude for Desktop has to be restarted.